**Two Audits Compared: `aso-audit` and `competitors` in the AppFollow AI Toolkit**

The AppFollow AI Toolkit plugin for Claude offers two audits, each available as a skill and as a slash command. They differ in scope, in output and in whether they change what is tracked. ASO stands for app store optimization.

| | `aso-audit` and `/aso-audit` | `competitors` and `/competitors` |
|---|---|---|
| Subject | One app | An app's real competitors |
| Geography | Per market | One region |
| Stores | App Store or Google Play | One or both platforms |
| Effect on tracking | Read-only | Adds the chosen competitors to tracking |
| Output | Eight scored checks and up to three dated priorities | A competitive audit |

The ASO audit examines a single app. Its eight scored checks include listing fill, top terms in the text, terms close to page one, and keyword gaps against search rivals. When it is run through `/aso-audit`, the checks are scored per market, the priorities number no more than three and carry dates, and the credit cost is stated before the first paid call.

The competitive audit looks at the apps around the subject. After finding the competitors and adding the selected ones to tracking, it reports share of search across live store results, newly discovered rivals, category position and 30-day rating velocity.

Rivals appear in both audits. In the ASO audit, search rivals are the reference for keyword gaps, while in the competitive audit the rivals are what is found, tracked and measured.